Rows returned by the Usage and Cost Analytics API on Claude Platform have a `workspace_id` field, and for the default workspace that field holds its real `wrkspc_` ID. To connect such a row to an individual Claude API request, a developer needs the ID of the workspace whose usage, cost and rate limits that request counted toward. The request's response supplies it in the `anthropic-workspace-id` header, ready to be matched against `workspace_id`.